`resource` identifies the MCP server that an access token is for. With Enterprise Managed Auth, the Claude Team and Enterprise feature that connects users to a connector without OAuth consent, a server behind an MCP tunnel should publish the connector's tunnel URL as its `resource`. If the server's Protected Resource Metadata names an internal hostname, Claude does not send that hostname. It sends the origin of the connector's tunnel URL in its place.